**Controlling server-side image processing in the Claude Messages API**

Before the model sees an image, the server may change it under certain conditions, such as the image being too large. You can choose the handling per image by pairing a condition (the key) with a transformation (the value). Conditions you don't mention fall back to their defaults. These pairs go in the image block's optional `transformations` object, and the two blocks below behave the same way because an empty object counts as omitted.

```json
{"type": "image", "source": {"type": "file", "file_id": "<file ID>"}, "transformations": {}}
```

```json
{"type": "image", "source": {"type": "file", "file_id": "<file ID>"}}
```